**Re-uploaded the plugin after `registration_pending`, and got it again. Now what?**

Read the `x-should-retry` header on that second Plugins API response.

`true` means the server treats the skill registration failure as temporary. Wait for the time in `retry-after`, then upload the same files again the way you did before. Every upload stores another version, so cap the attempts at a limit you choose.

`false` means stop and contact support with the `request_id`.

If you stop and an earlier version worked, you can serve it again: set `served_version_id` to that version, and the server registers its skills again. Doing so pins the plugin, so that the served version changes only when someone chooses it, and the pin cannot be undone.